An analyst who wants to steer a security investigation while it runs can inject context and set priorities in real time. This human-agent collaboration takes place in a dynamic canvas, where the analyst's expertise is joined with autonomous reasoning. The capability, presented on the Claude Marketplace as a way to accelerate investigations, belongs to CrowdStrike Charlotte AI.